A formal opinion on whether an incoming demand letter has merit has to come from outside counsel or from a more thorough analysis, according to Anthropic's litigation-legal plugin in the claude-for-legal repository. What in-house counsel get at intake is narrower: a rating that serves as a read for triage and does not settle the merits. That rating, and the stated limit against deciding merit definitively, come from the plugin's `demand-received` skill.